After a week of crashes during testing, Farid finds leftover server processes on his build machine. His script shuts the tool server down on its last line, which an exception never reaches.

A Model Context Protocol (MCP) client should keep its connection open for as long as it needs the server, and always close it, for example in a `finally` block. The Python client from the "Build an MCP client" tutorial (Python MCP SDK 2.4.0 or higher) follows this shape in `main`, abridged here:

```python
client = MCPClient()
try:
    await client.connect_to_server(sys.argv[1:])
    await client.chat_loop()
finally:
    await client.cleanup()
```

The `cleanup` method calls `await self.exit_stack.aclose()`, which closes the connection and shuts down the server subprocess. Because it sits in `finally`, it also runs after an error, and the connection stays open for the whole chat.